# Silent failure in Claude API prompt caching

Most integration faults announce themselves with an error status. A prompt cache miss on the Claude API does not. The request succeeds, the reply arrives as usual, and the only consequence is a larger bill. For that reason the token counts in the response's `usage` object are the single reliable evidence that caching is doing its job.

Prompt caching matches on a prefix: the rendered bytes of `tools`, `system` and `messages` up to a `cache_control` marker must equal what an earlier request stored. A *silent invalidator* is anything that alters those bytes without the developer intending it. Its symptom is a `cache_read_input_tokens` value, the count of tokens served from cache, that stays at zero across repeated requests whose prefixes are supposed to be the same. Comparing the rendered prompt bytes of two such requests exposes the culprit.

Invalidators typically arrive after launch. The first implementation caches correctly, and then a later edit breaks it. Someone inserts a dynamic field into the system prompt, ships a feature that rewrites conversation history, or lets the tool list stop being deterministic. From then on every request misses, and months can pass before anyone notices. The usage fields therefore deserve another look each time code that assembles prompts is modified.

A standing check is more dependable than a single inspection at setup. One form is an integration test that issues an identical request two times and asserts `cache_read_input_tokens > 0` on the second response. The other form is ongoing monitoring of the usage fields. Either one keeps checking after the initial implementation ships.